**Code review: parsing the error in a Claude Code PostToolUseFailure hook**

A command hook for `PostToolUseFailure`, the Claude Code event for a tool that started and then failed, reads its JSON input on stdin. The submitted Python script assumed a fixed layout for the `error` field:

```python
import json, sys
data = json.load(sys.stdin)
lines = data["error"].split("\n")
code = int(lines[0].split()[-1])
cause = lines[1]
```

**Comment 1: the format varies.** The `error` string is generally the text Claude gets as the failed tool's result, and it changes with the tool and the failure. Branch on `tool_name`, `is_interrupt` and the `Exit code N` first line. Everything else is display text.

**Comment 2: the first line can be missing.** Bash and PowerShell commands that ran and exited start with `Exit code N`. If Claude Code could not start the shell process, the payload may hold a bare message, and `int()` would crash.

**Comment 3: `lines[1]` is not the cause.** Output follows as one block with stdout and stderr interleaved. Long strings are cut in the middle around `... [N characters truncated] ...`, and Claude Code can add lines such as `Command timed out after 2m 0s`.

**Comment 4: read `is_interrupt`.** This optional boolean is true when the failure arrived as an abort, not as an error the tool reported. Cancelling a running tool does not fire this hook at all; the interruption message goes in the tool result.

Revised version:

```python
import json, re, sys
data = json.load(sys.stdin)
aborted = data.get("is_interrupt", False)
code = None
if data["tool_name"] == "Bash":
    m = re.match(r"Exit code (\d+)", data["error"])
    if m:
        code = int(m.group(1))
```